**Q: I've worked with SQL Server containers for years. My understanding is that Microsoft's Azure SQL Developer plugin for Claude doesn't point the agent at the SQL Server image at all. Have I got that right?**

Yes. Microsoft's Azure SQL Developer plugin has the agent use a different image. Its listing in the Claude plugin marketplace says that it teaches the agent its tasks "using the real Private Preview image instead of the SQL Server image." The image in question is that of Azure SQL Developer, which is the Azure SQL Database engine running locally in a container. The listing describes that image as a Private Preview, and it is the one that the plugin's agent skills use for work such as running the engine, connecting and migrating.